Turning a pitch deck template into a finished slide changes four kinds of element. Instruction boxes with colored backgrounds get removed or reformatted; data areas reading "[Insert data here]" receive cleanly formatted real data; a written description of a table is replaced by a true table object with rows and columns; and light body text on color becomes dark text on a light background. Behind all four sits the rule "The placeholder tells you WHAT to create, not HOW to format it," stated in the pitch-deck skill of Anthropic's financial-services repository.